A lesson named for a topic, then a matching "Try It Out" lesson: this pairing repeats four times in one Claude Academy course. "Working Memory" goes with "Try It Out: Working Memory", and "Steerability" goes with "Try It Out: Steerability". Next Token Prediction and Knowledge receive the same two-lesson treatment. Together these four sections form the core of the course called "AI Capabilities and Limitations".